**Your spend on the User profiles page**

**Your spend** is a figure on the operator's User profiles page in the Claude Console (https://platform.claude.com/customers/user-profiles). It doesn't count a Claude API request that you bill to a linked customer through Linked billing, a Claude Platform OAuth beta. The same request does add to **Requests** and **Tokens** on that page. Because the page refreshes about once an hour and a request can take a few hours to appear, wait for those two counts to rise before drawing a conclusion from an unchanged **Your spend**.